**End-to-end testing of Enterprise Managed Auth**

End-to-end testing of Enterprise Managed Auth, the feature that lets Claude connect an organization's users to a connector without OAuth consent screens, runs from a real Claude organization. That organization must be on a Team or Enterprise plan, and the tester must be signed in as an Owner or Primary Owner. Builders have two options: use their company's existing organization, or create a Team organization for testing.